**What has to be in place before I write any code for a Zoom integration? I have a free personal Zoom login and assumed that would be enough.**

That assumption doesn't match the prerequisites in the zoom-general skill, the cross-product reference in the partner-built Zoom plugin for Claude (GitHub repository anthropics/knowledge-work-plugins). It names three things. The first is a Zoom account on the Pro, Business or Enterprise plan, and a free plan is not among those it lists. The second is an app created in the Zoom App Marketplace at marketplace.zoom.us. The third is a set of OAuth credentials, meaning a Client ID and a Secret. Check your account's plan first, then create the Marketplace app and get its Client ID and Secret.